**Q: Surely a FHIR Condition has to include a diagnosis code? It seems like the whole point of the resource.**

That is a natural guess, but the `fhir-developer` skill in Anthropic's Claude for Healthcare plugin says otherwise. Its resource examples reference lists just one required field for an R4 Condition, `subject`, and adds a note that `code` and `clinicalStatus` are optional. The skill's sample Condition includes both optional elements anyway, coding diabetes mellitus in `code` and setting `clinicalStatus` to `active`. The required element in that sample is a reference to the patient:

```json
"subject": {"reference": "Patient/123"}
```